**An assistant that works out what it can watch**

Yuki is building an assistant that users connect to their own MCP servers. One user says "tell me when a new email arrives", another asks about repository pushes. She began hard-coding a handler for each kind of event and realized she cannot know which servers people will attach.

The client SDK guidance in SEP-3415, the MCP Events extension (Final, created 2026-10-05, non-normative appendix), starts from this same point: event names and arguments are not known at code time. A client discovers them at runtime by calling `events/list`, where a server lists each event type with its name, `inputSchema`, `payloadSchema` and delivery modes. The LLM typically drives that choice. The client SDK therefore offers a dynamic subscription API, `client.subscribe(name=..., arguments=...)` in the Python example, which Yuki calls with whichever event name and arguments the model picks.